A `(filename, content, content_type)` tuple is one of the values that `client.files.upload` accepts for `file` in the Anthropic Python SDK (0.124.0 or later, no beta header). It spells out the name and the type of the file being sent to the Claude Files API:

```python
import anthropic

client = anthropic.Anthropic()
uploaded = client.files.upload(
    file=("report.pdf", open("report.pdf", "rb"), "application/pdf"),
)
```

An open binary file object passed alone is valid for `file` as well.